**Looking at my agent's Claude API traffic, the system prompt and tool definitions show up in every request. Is my loop buggy?**

That is normal. Each turn of an agentic task resends the entire conversation so far: the system prompt, the tool definitions and every prior turn. The request on turn 12 carries turns 1 through 11 along with the new content, and the conversation keeps growing from there. Over a 40-turn task, the first turn is sent 40 times. Anything large that sits early in the conversation, such as long tool definitions, is therefore paid for repeatedly. Prompt caching is the first remedy. The material is still sent, but whatever is already cached is billed at the model's cache-read rate, which differs by model.